# Worked example: the ten-minute life of a Claude Tag gateway token

Claude Tag authenticates to a gateway connected through Federated agent access with a signed identity token. Suppose one is issued at 12:00:00 with these time claims (other claims omitted, values illustrative):

```json
{
  "iat": 1800000000,
  "nbf": 1799999985,
  "exp": 1800000600,
  "jti": "example-token-id"
}
```

`iat` counts seconds since the Unix epoch. `nbf` falls 15 seconds earlier, which is current behavior that may change, and libraries check it automatically. `exp` is 600 seconds after `iat`, and `jti` uniquely identifies this token.

**12:00 to about 12:05.** The session makes many requests to the gateway, and the same `jti` arrives repeatedly. Claude reuses a token for roughly half its lifetime, about five minutes, or until the gateway returns 401 for it (current behavior, may change). The repeats are not replays. Other `jti` values can show up in the same period, because a busy session can use many tokens simultaneously. Google Cloud and an authorization server would each see a token only once per exchange.

**12:06.** An admin removes the gateway in the console, and Claude stops using it immediately. The token from 12:00 remains valid, however. Tokens can't be revoked ahead of expiry, and no revocation list or introspection endpoint exists. Any token issued before a removal lasts until it expires, within 10 minutes.

**12:10.** The token reaches `exp`. A verifier should allow up to 60 seconds of clock skew, so this gateway might accept it until 12:11. For the same kind of reason, `exp` marks the earliest point at which a token may stop working: cloud providers apply their own grace.